A vendor-link application in Anthropic's Verification Portal, used to request zero data retention or Enterprise Frontier Safeguards (beta) on Claude requests through a software vendor, has three prerequisites:

- The applicant holds the Organization Admin role in the company's organization on the Claude API. An individual account can't apply.
- The applicant holds the Organization Admin role in each organization already linked to that one in the portal.
- The applicant signs in with a work email address on the company's domain.